**Letting members decide how Claude uses a Microsoft 365 tool**

A Team or Enterprise organization can hand the choice about a Microsoft 365 connector tool to its members, bounded by its other settings and by Anthropic's limits. Two consequences follow. Claude can run the tool in **Auto** with no prompt, and members whose earlier personal choice was to always allow the tool can find that Claude's questions stop at once. The organization setting that produces this behavior is **Always allow**, selected in the tool's row.